**Is there an official shape for an eval runner?**

*I was sure a Claude app eval had to be a standalone script with some standard structure. Our repo's tooling is all Click commands in `scripts/`. Do I break the pattern?*

Keep the pattern, because no particular form is required. The runner can be a script, a test file or whatever fits the repo. With a `scripts/` directory full of Click CLIs, the natural choice is one more Click CLI. A codebase where everything is pytest would get a pytest test instead.

The guidance is to keep it simple and to write it in your codebase's idiom. Whatever the form, it loads the inputs, runs the app on each, grades the outputs, writes per-case results to disk, and prints the headline score with a confidence interval.